A computer science lecturer, Dr. Okafor, is reviewing a student project in which four AI agents pass a coding task down a line. The logs are long, the bill is high, and the final result drifts from the original request.

Anthropic's article "Building multi-agent systems: When and how to use them" describes this failure mode as a "telephone game." When agents are split by problem type, they pass information back and forth, and each handoff degrades fidelity. The article reports one experiment with agents specialized by software development role (planner, implementer, tester, reviewer) in which the subagents spent more tokens on coordination than on actual work.

Dr. Okafor points the student to the principle the article draws from such failures: split agents by the context each piece of work needs, not by role.